**Timeline: three rounds of Claude runs on DeepResearch Bench II**

Anthropic's figures for this research-agent benchmark come from three separate rounds in 2026, and knowing the round tells you what a number covers.

**October 22.** Claude Fable 5.1, Claude Opus 5.5, and Claude Sonnet 5.5 ran at the same effort levels as in the November 3 round. These runs feed the caching chart and the effort chart; Claude Fable 5.2 is not among them. To show cost without prompt caching, the caching chart takes the recorded requests and bills each input token at the uncached rate. The cache breakpoints in the runs were set by the evaluation harness.

**November 3.** The main measurement on the Messages API added Fable 5.2, ahead of its release. On 44 fully graded tasks, Fable 5.2 at `high` effort scored 1.9 points under Opus 5.5 at `medium`. In this round the search tool trimmed queries longer than 120 characters back to the last whole word and notified the agent. That happened on 57% to 59% of Fable 5.2's searches and 49% of Sonnet 5.5's, against 26% to 31% in the remaining settings. Comparing runs of the same task, Fable 5.2 did not score lower when more of its searches were trimmed.

**November 6 and 7.** Only Fable 5.2 and Opus 5.5 ran again, in two sets of three runs per model. One set kept the trimming and the other refused long queries. On the 43 tasks scored in both, Fable 5.2 at `high` was behind by 0.9 points under trimming and by 1.9 (95% interval 0.0 to 3.7) under refusal. The 1.0-point difference between the sets was not a measurable change.